`eas-update-insights` is a skill in the Expo plugin for Claude that checks the health of updates published with EAS Update, a paid EAS service. The measures it covers are crash rates, install and launch counts, unique users, payload size, and the split between embedded and over-the-air (OTA) users per channel.